To value a company in an initiation report, the Excel model needs 5-10 comparable companies and 5-10 precedent transaction deals. It also needs a discounted cash flow (DCF) model showing every calculation, the weighted average cost of capital (WACC) with each component, and a terminal value calculation. Bull, Base and Bear scenarios and two sensitivity tables round out the set. The requirement comes from the equity-research plugin's initiating-coverage skill, whose quality checklist is published in the anthropics/financial-services GitHub repository.